**I only run the Compliance API integration, not identity. Should I loop in our SSO admin before asking to verify a new domain?**

Yes, if your parent organization requires SSO. Verifying a domain makes the Activity Feed record account-level activities, such as trusted device and step-up events, for members on it. It also changes sign-in: the newly verified domain requires SSO for the same products that the parent organization does.

That requirement reaches everyone with an email address on the domain, whether or not they are members of your organization. Each of them must then sign in with SSO, and a person who is not set up in your identity provider cannot sign in. Your SSO admin can confirm who is set up there before verification.